**Q: Claude Code says writes to settings files are blocked, but the file is just the config I passed with `--mcp-config`. Isn't that a bug?**

No. While `permissions.blockWritesOutsideWorkingDirectories` is on, Claude Code counts more than your ordinary settings files as settings files, and Claude can't write to any of them. A file you passed to `--mcp-config` or to `--agents` is in that group. To change such a file, edit it yourself.

The stored copy of server-managed settings is treated the same way, along with the files kept with it. The remedy differs for those: ask an Owner to change the setting in server-managed settings. So look at the path in the error message, decide which kind of file it names, and pick the matching fix.